**Q: The HireOtto Marketing Skills listing shows a "Verified" label. My understanding is that this refers to the developer's identity. Correct?**

Yes. "Verified" is the developer tier shown for HireOtto Marketing Skills in the Claude marketplace, and the listing explains the tier this way: "Verified plugins come from developers whose identity Anthropic has verified." The developer in this case is HireOtto, so the label says that Anthropic has verified HireOtto's identity. The same listing places the plugin in two categories, Marketing and APIs.